**`./workshop check` in the Agent SDK workshop**

`./workshop check` is the diagnostic command in Anthropic's Agent SDK workshop repository (anthropics/agent-sdk-workshop), a set of Python exercises built on the Claude Agent SDK. It automatically catches most of the common problems that participants run into, so it is meant to be run before any manual troubleshooting. The command also verifies that `ANTHROPIC_API_KEY` is set, which makes it the way to confirm a fix to the `.env` file.

```bash
./workshop check
```